**Where to spend tuning time when adopting a newer Sonnet**

A developer holding a library of Claude Sonnet 4.6 prompts can expect them to perform well, unmodified, on Claude Sonnet 5, a model whose notable strengths are coding and agentic work. Attention is better directed at behaviors that commonly need adjustment. These include how long responses run, which effort level (the setting for intelligence versus token spend) the workload uses, and adaptive thinking, which Claude Sonnet 5 enables by default.